An HR operations lead is asked whether staff may connect their AI assistant to the company's Workday system. His questions are practical: could an employee see records that are normally closed to them, or push a change through without the usual sign-off?

The Claude marketplace listing for the Sana from Workday plugin addresses both points. According to the listing, "Sana uses only the Workday information each person is allowed to see." It also states that "The same permissions, approval chains, and business rules apply to every answer and action."

By the listing's account, then, the limits cover both reading and doing. An answer draws only on what that person may see in Workday, and an action taken from Claude remains subject to the approval chain and business rules that already govern it.